**Which Managed Agents resource can be paused or run?**

Only one resource in the Claude Managed Agents (beta) SDK has methods for pausing, lifting a pause and running. Agents, environments, sessions, vaults and memory stores lack such methods. The resource that has them is the deployment, which can also be created, updated and archived. Python and TypeScript code finds the three lifecycle calls at `client.beta.deployments.pause`, `client.beta.deployments.unpause` and `client.beta.deployments.run`. Go developers need to check the SDK repository, as those names are undocumented so far.